Sofia is writing a gatekeeper for her game studio's build automation. It should approve most of Claude's actions, refuse some with an explanation, and occasionally adjust a request before it runs. Her first draft replies with a plain "yes" or "no".

In Claude Code, this gatekeeper is the tool passed to `--permission-prompt-tool`. It must return one text block whose text takes one of two forms. To approve:

```json
{"behavior": "allow"}
```

To refuse:

```json
{"behavior": "deny", "message": "<reason>"}
```

To change the tool call's input, she adds `updatedInput` to the `allow` object. From v2.1.86 through v2.1.206, an `allow` needed `"updatedInput": {}` to keep the input. If Claude Code can't read the answer, it reports `Permission prompt tool returned an invalid result`, and the waiting call doesn't run.